The team behind a code review tool keeps a record of every infrastructure command it runs. Its lead plans to connect an Amazon S3 bucket in the Claude Console today and collect the file and commands for that record on Friday.

Friday may be too late. She is setting up customer-owned storage for Enterprise Frontier Safeguards (EFS), a beta that keeps a workspace's Sealed Safety Data in a bucket in the team's own cloud account. The setup file and its commands appear in the **Connect storage** dialog at the **Create in AWS** step, which she reaches by entering the bucket's details. Once **Test setup** passes, the Claude Console doesn't show them anymore.

So she stops at **Create in AWS**, saves the file and the commands, and only then runs the file and moves on to the test.